Headers and the parsed message can both be obtained from one Claude API call in the Anthropic Python SDK. Suppose your code wants to print the `request-id` header next to Claude's reply. It needs the raw HTTP response for the header and the usual message object for the content. Calling the method through `.with_raw_response`, a property of the client and of its resources, covers the first need, and `.parse()` on the result covers the second.

```python
raw = client.messages.with_raw_response.create(
    max_tokens=1024,
    messages=[{"role": "user", "content": "Summarize this week"}],
    model="claude-opus-5-6",
)

request_id = raw.headers.get("request-id")
message = raw.parse()
print(request_id, message.content)
```